**If I want the model to use a helper function during an MCP sampling call, do I first have to register it as one of my server's tools?**

No registration is needed. In Model Context Protocol (MCP) Sampling, the feature that lets a server request a language model generation via the client, the definitions in the request's `tools` array are scoped to that sampling request. They don't have to correspond to registered tools, so you can define a helper meant only for that exchange.

The client must have declared the `sampling.tools` capability before your server sends such a request. Sampling is also deprecated as of protocol version `2026-07-28`, and existing implementations SHOULD migrate to integrating directly with LLM provider APIs.